The `/ip-legal:takedown` skill in the ip-legal plugin of Anthropic's claude-for-legal repository uses two kinds of gates, meaning checkpoints that hold the work until they clear. The loud gate applies in both `--send` mode (DMCA takedown notices) and `--counter` mode (counter-notices), and it runs before any final output is written. The fair-use gate (*Lenz*) belongs to `--send` mode, is separate, and runs earlier. If fair use is found "debatable" or "likely", the draft stops and the matter is routed to attorney review.